Lovable ran its early access testing of Claude Opus 4.6 on two tracks, according to Anthropic's February 9, 2026 article. The first track used design benchmarks and complex task evals to get the structured picture. The second consisted of what Lovable calls "vibe checks," in which engineers build apps with the new model to feel where it is stronger and where it breaks.